**Meeting notes: choosing between two results for the Claude-based search assistant**

*Purpose.* The product owner decides what to ship after a measured latency search, which compared many changes to our Claude API workload on our eval.

**1. What was agreed.** Noor showed the one-screen plan from the first stage: the levers (candidate changes) in, the levers out with reasons, the budget and the cost limit, along with the order of work, the duration, a price range and the deliverables.

**2. Money.** Finance asked whether the amount approved last month caps production spending. It does not. That amount was the budget for measuring, set in dollars and time. The cost limit per task is a separate decision, which the owner had named alongside the plan.

**3. The two results.** The search picks the best result at no more than today's cost and the best result within the cost limit. Both were presented.

**4. Which changes mattered.** Each kept change was removed once to find its share, and Noor went through those shares.

**5. Where the figures come from.** Felix recalled a faster time from an earlier stage and asked why it was missing. The reported numbers come from a final fresh pass that re-ran both results, and the decision rests on them. A pass runs a set of configurations (mixes of model, effort and thinking) interleaved over the same tasks. Felix also asked whether the comparison with today's setup used old timings. It didn't: the current setup is the baseline, and it is among the configurations of every pass, including the last.

*Decision.* The owner chose the result at no more than today's cost.